**Q: Here's a strange one. The same Zoom access token succeeds on one REST endpoint and gets rejected on another. What's the most likely culprit?**

A: Check the OAuth app type before anything else. According to the Token + Scope Playbook in the partner-built Zoom plugin, part of Anthropic's knowledge-work-plugins repository, the wrong app type is the number one cause of the complaint "token works for endpoint A but not endpoint B".

The playbook describes two types. Server-to-Server OAuth handles backend automation without a user consent screen, and User OAuth (authorization_code / PKCE) handles per-user actions with user consent. Work out which of these issued your token. If the type turns out to be correct, the playbook moves on to the `me` keyword rules, scopes, expiry, and the token's account and app.